At the level of a whole database, the Zite plugin for Claude covers listing, getting and creating, through these tools:

```
list_databases
get_database
create_database
```

Updating or deleting a database is absent from the tool list on the plugin's Claude marketplace page. Tables, fields and records differ in this respect, since the Zite listing shows update and delete tools for each of them, such as `update_table` and `delete_table`.